Some quiz questions never arrive in a security-awareness course builder that runs on Claude Fable 5.2 (`claude-fable-5-2`). The PHP logs show `stopReason` equal to `'refusal'` on those Claude API responses, and nothing happens afterwards. The developer had assumed that a second model would take over automatically.

That takeover is called a refusal fallback, and it is opt-in. Unless the developer asks for it, a refused request simply stops. For that reason, new Claude Fable 5.2 code should carry the server-side `fallbacks` parameter by default. It is a beta feature: it goes on the beta messages call with the beta header `server-side-fallback-2026-07-01`, and the fallback model is `claude-opus-4-8`.

In the Anthropic PHP SDK, the developer switches to `$client->beta->messages->create()` and adds these arguments:

```php
fallbacks: [['model' => 'claude-opus-4-8']],
betas: ['server-side-fallback-2026-07-01'],
```

Providers without server-side support need a client-side retry instead.